At a moving company, an agent on Claude Opus 4.8 quotes jobs. To stay quick, it has reasoning switched off. Every quote request compels a call to the pricing function, and the agent books trucks by clicking through a desktop scheduler.

All three habits need work for Claude Opus 5.6, where thinking is always on and a tool call can't be forced:

1. Remove the `disabled` thinking type from requests.
2. Replace forced tool use with `auto`.
3. Move computer use, the feature behind the clicking, to the toolset, and update the agent loop to match.

The same three steps apply to Messages API code arriving from Claude Opus 5, 4.7, 4.6, 4.5, or 4.1, or from Claude Sonnet 5. Changing only the model ID can turn working requests into 400 errors. Steps that alter `tools` belong in new conversations.